**agents-md when the engine loads no instruction files**

The agents-md plugin in Claude Code walks the directory tree for `AGENTS.md` files, but that walk finds none where the engine itself loads no instruction files. Three cases produce this: `--bare` used without `--add-dir`, `--safe-mode`, and `CLAUDE_CODE_DISABLE_CLAUDE_MDS`. In each of them the plugin adds nothing, and this holds for `CLAUDE.md` and `AGENTS.md` alike.